A trader who wants to describe a rule in words, test it, and then see how it holds up on years the rule never saw can find a tool for that in the Claude marketplace on claude.com. The plugin that offers this is called QuanterLab. Its marketplace entry says the work runs through the trader's QuanterLab account.